**Could someone show a full Python request that takes a tool away from Claude after the first user turn, without breaking the cache?**

This uses the mid-conversation tool changes beta through the Anthropic Python SDK on `claude-opus-5-6`. `tools` stays unchanged, and a system message with a `tool_removal` block withdraws `get_weather` by name. Earlier turns remain byte-identical, so the prompt cache still hits.

```python
import anthropic

client = anthropic.Anthropic()

response = client.beta.messages.create(
    model="claude-opus-5-6",
    max_tokens=1024,
    betas=["inline-tools-2026-09-15"],
    tools=[
        {
            "name": "get_weather",
            "description": "Get the current weather for a location.",
            "input_schema": {
                "type": "object",
                "properties": {
                    "location": {"type": "string", "description": "City name"},
                },
                "required": ["location"],
            },
        },
    ],
    messages=[
        {"role": "user", "content": "Say OK."},
        {
            "role": "system",
            "content": [
                {
                    "type": "tool_removal",
                    "tool": {"type": "tool_reference", "name": "get_weather"},
                },
            ],
        },
    ],
)
```

On Amazon Bedrock or Claude Models on Google Cloud (Google managed), the header is `mid-conversation-tool-changes-2026-07-01` instead.